**I use the Code tab in the Claude Desktop app. Can I just follow the regular Claude Code instructions for Google Cloud's Agent Platform?**

No. Using Google Cloud's Agent Platform (formerly Vertex AI) in the **Code** tab of the Claude Desktop app calls for different setup steps, and which ones depends on who installed the app.

* If your organization installed the Claude Desktop app, ask your administrator to configure the app for Agent Platform.
* If you install the Claude Desktop app yourself, follow the single-machine setup steps and enter the connection and model values for Agent Platform.

The standard Claude Code setup for Agent Platform, through the login wizard or environment variables, is not the route for the Code tab in either case.